**`MessageCreateParams` does not belong in a Rust Message Batch**

`MessageCreateParams` is the wrong type for a request placed inside a batch in the Anthropic Rust SDK. Every entry sent to the Claude Message Batches API takes `BatchCreateRequestParams` instead, which holds that entry's model, messages and token limit. The correct type lives in the `anthropic::types::messages::batches` module:

```rust
use anthropic::types::messages::batches::{BatchCreateRequest, BatchCreateRequestParams};
```

The built value is then handed to `.params(...)` on `BatchCreateRequest::builder()`.